Marek clicked past a startup message about his configuration because he was in a hurry to fix a bug in his game's build script. An hour later one of his permission rules clearly wasn't working, and he started deleting lines from his settings one at a time to find the culprit.

Claude Code offers two tools that replace the guesswork. After continuing past a settings problem, he runs `/status` inside the session to see which files are affected. For the specifics, he goes to his terminal and runs:

```bash
claude doctor
```

`claude doctor` lists the settings entries that Claude Code rejected and gives the details of each error. The two commands divide the work: `/status` tells Marek where the trouble is, and `claude doctor` tells him which entries were refused and what went wrong with them.